**Input validation in v2 of the MCP TypeScript SDK**

v2 of the MCP TypeScript SDK checks tool arguments against the tool's Zod input schema, and arguments that fail never reach the handler. The client instead gets an `isError: true` result. In the mcp-builder skill's v2 guide, the search schema requires `query` to have at least two characters, and a shorter value produces the message shown after the field:

```typescript
query: z.string().min(2).max(200).describe("Text to match against user names and emails"),
```

```
Input validation error: Invalid arguments for tool example_search_users: query: Too small: expected string to have >=2 characters
```